**Worked Example: Preparing to Connect to a Zoom Webinar over RTMS**

Suppose a production service receives the webhook for a Zoom webinar that is to be streamed through Zoom RTMS, the system that passes audio, video, transcript, chat and screen share data to a developer's server over WebSockets. The steps follow the RTMS connection architecture guide in the partner-built Zoom plugin (anthropics/knowledge-work-plugins).

*Finding the identifier.* The handshake signature needs an ID for the event, and that ID arrives in the webhook payload. A developer might reach for `webinar_uuid`, but webinars are signed with `meeting_uuid`, exactly as meetings are. Only Video SDK uses `session_id`. One line covers all three products:

```javascript
const idValue = payload.meeting_uuid || payload.session_id;
```

For this webinar, the expression evaluates to the meeting UUID.

*Finding the stream.* The signed message also includes a stream ID, which the service reads from the `rtms_stream_id` field of the same payload.

*Reading the region.* The signaling URL comes from `server_urls` in the webhook payload. Say it has the form `wss://rtms-sjc1.zoom.us/...`. Its `sjc` code places the Zoom server in San Jose, California. The other codes the guide lists are `iad` for Washington DC, `sin` for Singapore, `fra` for Frankfurt, Germany, and `syd` for Sydney, Australia.

*Choosing a worker.* Since this is a production system, the guide's recommendation applies: route to workers in the same region as the Zoom server to reduce latency. The service therefore hands this webinar to a worker in the San Jose region, whereas a URL containing `fra` would point to one in the Frankfurt region.